The two sample identifiers "rbac_group_012rppKaSVsmTo6NqRDXQXNF" and "user_01WxYzAbCdEfGhJkMnPqRsTu" can be told apart by how they start. The first, with the `rbac_group_` prefix, is the ID of an RBAC Group, and the second, with the `user_` prefix, is a user ID. They fill the `rbac_group_id` and `user_id` fields in the example response of List RBAC Group Members, a Claude API endpoint that is restricted to Claude Enterprise organizations.